The `helm template` command writes out the manifests that the Claude Enterprise MCP tunnel chart would deploy. Run it in the directory that contains `values.yaml`, with the chart version and digest that you verified:

```bash
helm template mcp-tunnel \
  oci://us-docker.pkg.dev/anthropic-public-registry/charts/tunnel:<chart-version>@<chart-digest> \
  -n mcp-tunnel \
  -f values.yaml > rendered.yaml
```

In `rendered.yaml`, each `image` should carry a digest that you verified. One exception exists: an image that you built on top of a verified one for a forward proxy shows your own digest.